A reporter writing about hunger relief technology needs a sense of scale for FreshTrak, the pantry software made by Mid-Ohio Food Collective, and wants to know what happens to someone a doctor sends for food. Anthropic's case study of the Food Collective gives both answers. FreshTrak serves 35,000 families a day on average across the country, which the case study puts at more than 12.5 million household visits a year. The daily number is an average and covers the whole nation, well beyond the Food Collective's 20-county Ohio region. As for medical referrals, every neighbor who arrives through a physician's referral is enrolled in the food Farmacy before walking in. The Mid-Ohio Farmacy program runs on FreshTrak Health, whose integration, built with Claude, carries the referral into FreshTrak and enrolls the patient.